Remote Control clients lost access to one slash command in Claude Code on September 29, 2026, when version 2.1.285 shipped. A user working in a session from such a client can no longer run it from there. The command that the release blocked for Remote Control clients is `/claude-api`.